The server logs show a 200 for every request, yet the Claude Office add-in behaves as if it received nothing. A DevOps engineer at a property firm reads the add-in's logs and finds no explanation.

Anthropic's claude-for-msft-365-install bootstrap guide calls this the most common "it's not working" cause. The add-in is a browser, and its fetches happen browser-side from inside the Office taskpane. CORS, the browser's check on cross-origin responses, therefore applies to every one of them: `bootstrap_url` (the endpoint that returns per-user config), every `mcp_servers[].url`, and every `skills[].url`. Each response needs this header:

```
Access-Control-Allow-Origin: https://pivot.claude.ai
```

Without it, the server returns 200, but the browser blocks the response before the add-in sees a byte, and nothing in the add-in's logs says why. He should check each of those URLs for the header.